**Fixing scrolling that is too fast or slow in Claude Code fullscreen rendering**

If your terminal amplifies wheel events and scrolling races by in Claude Code's fullscreen rendering, a multiplier under 1, for example `0.5`, slows it down. If the terminal emits a single unamplified event for each wheel notch, a multiplier of `3` gives the same pace as `vim`. Both adjustments are made with `CLAUDE_CODE_SCROLL_SPEED`, whose value must be positive and no greater than 20. Setting it changes nothing in the JetBrains IDE terminal, where Claude Code handles scrolling in its own way.